Claiming agent sessions from a queue and running them on your own hosts is the job of a self-hosted worker, and just one API is listed as supporting it. That API has beta status on Claude Platform on AWS and on the Claude API, and using it calls for the beta header `managed-agents-2026-04-01`. Its name is the Managed Agents API, the API of Claude Managed Agents.